Every weekday morning, an online furniture store needs an agent to compare competitors' prices. The developer keeps a small server alive just so that a timer script can call the API and start a session, and whenever that server goes down, the report never arrives.

Claude Managed Agents (beta) has scheduled deployments for this job. A scheduled deployment runs an agent on a recurring cron schedule, and each firing creates a session. The weekday schedule moves into the deployment, and the timer script can be retired. The developer creates one with `POST /v1/deployments` and the header `anthropic-beta: managed-agents-2026-04-01`, or with `client.beta.deployments.create` in the Python or TypeScript SDK, which sets that header automatically. Deployment IDs start with `depl_`, and the pause, unpause, update, run and archive endpoints all take that ID in their path.